A subtitling studio uses a recorded macro to fetch scripts from a client website and paste them into a desktop timing editor. The macro fails whenever a window moves, so a developer wants Claude to handle both halves.

Each half has its own tool. The computer use tool, for the editor, is made up of 17 tools, works with coordinates, and has image limits. The browser use tool, for the website, has member tools and a `browser_state` block. Each tool has its own security considerations.

The beta browser and computer use SDK toolsets run both from Python or TypeScript on supported models such as Claude Opus 5.5. The SDK doesn't resize a computer toolset's images, and the API rejects an image over the model's limits. A computer call's `confirm` approval callback receives the tool and its input, not the screen, and the browser's URL policy sees only `navigate` calls.